An amateur football league's app gives each club five AI-written season reviews a month and counts one review per API call. Lately, clubs with long seasons lose two or three credits for a single review from `claude-opus-5-5`.

The counter assumes that one turn equals one request. Under Resumable Messages, a beta on the Claude API (beta header `resumption-2026-10-08`), that assumption fails: a response can pause at `max_tokens` or the server timeout, and a resuming request carries the same turn forward. The app should group those requests and deduct one credit per turn.

For its own cost estimates, the developer applies the Resumable Messages pricing rules, which cover how the requests of a turn are billed. A paused stream reports usage next to the token:

```sse
event: message_delta
data: {"type": "message_delta", "delta": {"stop_reason": "max_tokens", "stop_sequence": null, "stop_details": {"type": "max_tokens", "resumption": {"type": "available", "token": "Er0BCkYIBxgC..."}}}, "usage": {"output_tokens": 32768}}
```